**Q: I've wired up a new feature for my Zoom Windows Meeting SDK bot. Should I write all the behavior and then test, or is there a suggested order?**

Build it up in stages. The SDK architecture guide in the Zoom plugin (anthropics/knowledge-work-plugins) recommends testing incrementally, in this order:

1. Start with event logging only, so the listener's callbacks just print when the SDK calls them.
2. Verify that the events fire correctly.
3. Add action methods one at a time.

Action methods are the controller calls that change state, such as `MuteAudio` or `SendChatTo`. A logging-only callback can be as small as this:

```cpp
void onUserAudioStatusChange(IList<IUserAudioStatus*>* lstAudioStatusChange) override {
    std::cout << "[AUDIO] Audio status changed" << std::endl;
}
```

Incremental testing is the last of the six steps in the guide's recipe for implementing any feature.